**The thread switch on the beta tool runner**

The `thread` option, set to false when the runner is created, stops the Claude SDK's beta tool runner from using a message thread (beta, header `message-threads-2026-08-12`), which it otherwise does by default. Go inverts the flag and calls it `DisableThread`.

```text
Python:      tool_runner(..., thread=False)
TypeScript:  toolRunner({ ..., thread: false })
C#:          ToolRunner(parameters, tools, thread: false)
Go:          BetaToolRunnerParams{DisableThread: true}
Java:        ToolRunnerCreateParams.builder().thread(false)
PHP:         toolRunner(..., thread: false)
Ruby:        tool_runner(..., thread: false)
```